Step 5 of Anthropic's six-step AI code migration process, set out in the July 16, 2026 article "How Anthropic runs large-scale code migrations with Claude Code," is the stage where the translated and compiled program is run. Its mechanical source of truth is the set of crashes from the smoke test, which plays a role similar to the compiler error list in step 4. The crashes are grouped by root cause, and adversarial subagents review those groups.